Permanent archiving is how access gets cut off, whatever kind of leak occurred, on one type of research preview MCP tunnel in Claude Enterprise. The archive is the third action, and there is no undo for it. Before it, an Owner or Primary Owner revokes the Tunnels API keys and then removes the connectors, and the same role performs the archive. After it, your Anthropic account team is contacted. The tunnels handled this way carry the banner "This is a beta tunnel" on their page in claude.ai.